**The `repeat` parameter of `key`**

`repeat` is an optional input of `key`, the member tool that presses a key or key combination in Claude's `computer_toolset_20260801` toolset. It tells your application how many times to press what `text` names, from 1 to 100, with a default of 1. The `tool_use` block below stands for four presses of Tab:

```json
{
  "type": "tool_use",
  "id": "toolu_01Sb4g7TkY9wLu3pX6zM8eQc",
  "name": "key",
  "toolset_name": "computer",
  "input": { "text": "Tab", "repeat": 4 }
}
```